An engineer who writes code and a sales rep who closes deals do not expose a company to the same legal risks when hired in another country, so job function matters. Unanswered intake questions are informative too, which is why the user is asked to answer what they can. Both points appear in the opening intake questions of `international-expansion`, the international hiring skill in Anthropic's employment-legal plugin on the claude-for-legal GitHub repository.